A team moving its Claude Managed Agents (beta) work to a new environment may still have sessions running on the old one. Those sessions should keep going, and the old environment, the configuration they were created against, should become read-only. Archiving produces both results. With the Anthropic Java SDK, the call is `client.beta().environments().archive(...)`, given the old environment's ID.

```java
client.beta().environments().archive(environment.id());
```